"Here's what I captured — anything wrong?" is the question Claude is instructed to put to the user before a litigation practice profile is finalized. The profile itself follows the sections of the template stored at `${CLAUDE_PLUGIN_ROOT}/CLAUDE.md`, gets a dated footer, and is written to `~/.claude/plugins/config/claude-for-legal/litigation-legal/CLAUDE.md`, with any missing parent directories created along the way. These steps belong to the `cold-start-interview` skill of the litigation-legal plugin, published in Anthropic's GitHub repository anthropics/claude-for-legal.